**Q: What kinds of messages can my client send into a Claude Managed Agents session?**

Communication happens through events, named `{domain}.{action}`. Every event has a `processed_at` field, where null means the event is still queued.

There are six user events you can send:

- `user.message` sends a message.
- `user.interrupt` stops the agent mid-execution.
- `user.custom_tool_result` returns the result of a custom tool that you ran.
- `user.tool_confirmation` allows or denies a gated tool.
- `user.define_outcome` defines an outcome for the session.
- `user.tool_result` applies to self-hosted setups only.